Picture a single workspace that sends Claude API requests to two models: Claude Opus 5.5, which has no data retention requirement, and a second model that requires 30-day retention. To use the second model with data retention, the team changes one setting. From then on, requests to both models are retained, because the setting's scope is the entire workspace and every model that it calls. The setting in question is 30-day data retention, enabled on the workspace.